**How to get a capped multiagent session moving again, in the right order**

In Claude Managed Agents (beta), the threads of a multiagent session share one session budget, a hard ceiling on spend priced at public list rates. These steps apply once that ceiling is reached.

**1. Expect a staggered stop.** Threads pause one by one. A thread may already sit at `budget_reached` while a sibling is still finishing the request it had in flight.

**2. Answer whatever is pending.** If one thread waits on `requires_action` and another is paused at `budget_reached`, the session as a whole reports `requires_action`. Send the answer. It counts as a settle event, meaning an event that wraps up work already in progress, and the budget lets it through. The accepted settle events are `user.tool_confirmation`, `user.tool_result`, `user.custom_tool_result` and `user.interrupt`. Settling records the result without starting a new model request.

**3. Hold back new instructions.** A `user.message`, like any event that starts new work, is refused with a 400 error while the session is at or over its budget. The error message names the settle events that remain acceptable.

**4. Set a higher cap.** Read `usage.list_cost` on the session and pick a value at least a cent above it. A cap equal to or below the consumed list cost fails with status 400. In Python, this sets the cap to $5, written as 500 cents:

```python
updated_session = client.beta.sessions.update(
    session.id,
    budget={
        "type": "limit",
        "max_list_cost": {"amount": "500", "currency": "USD"},
    },
)
```

An accepted update resumes the work that the budget paused. A workflow run that an interrupt paused stays paused until you send a `user.message` asking the agent to continue its runs.